A general counsel with a two-lawyer team notices that most of the confidentiality agreements crossing her desk are harmless, yet each one waits in the same queue as the rare dangerous one.

The nda-review skill in Anthropic's `commercial-legal` plugin (claude-for-legal repository) starts from the same observation: "Most inbound NDAs are fine. A few have landmines." It aims to sort non-disclosure agreements in under a minute so legal reads only the ones that matter.

Each of its three colors carries a goal. A GREEN NDA should need nothing more than a signature. A YELLOW NDA needs a lawyer's eyes on one or two specific things. A RED NDA stops before anyone wastes time. The criteria that place an agreement in each bucket come from the team's own playbook, and GREEN requires attorney-reviewed playbook positions.